WebSocketHandler is a backend part of the UI State and Components System in the email-agent demo (anthropics/claude-agent-sdk-demos). It broadcasts state updates and components. On the other end of the WebSocket connection is the frontend, which is written in React and contains two pieces of this system: a Component Renderer and a Component Registry.